**Q: My notes say to run `/design-login` in Claude Code before `/design-sync`, but the login command doesn't exist on my install. Am I missing a step?**

Your notes predate Claude Code 2.1.349 (December 16, 2026). Standalone Claude Design had closed, and that release removed three commands as a result:

- `/design-login`
- `/design consent`
- `/design revoke`

The `/design-sync` command stayed, but its target narrowed. For the same reason, the release changed `/design-sync` to publish only to Design System artifacts. Remove the three retired commands from your notes, and expect `/design-sync` output to go to a Design System artifact on 2.1.349 or later.